**Who made GDPval, and who marked the answers when Anthropic ran it on Claude?**

OpenAI published it in 2025 under the title "GDPval: Evaluating AI Model Performance on Real-World Economically Valuable Tasks." The benchmark asks for knowledge-work deliverables and scores each one against a rubric for its task.

In the run that Anthropic reports in "Optimizing for cost and intelligence", a Claude model did the grading. Because of that, the absolute scores may differ from GDPval results published elsewhere, so a gap between the two isn't necessarily an error. Mention the Claude grader whenever you repeat one of Anthropic's GDPval scores.